**My test runs dump huge amounts of output and eat up my Claude Code conversation. Is there a way to keep only the useful part?**

Delegate the run to a subagent, a helper that works in its own context window. Isolating high-volume operations is one of the most effective uses for subagents: the verbose output remains in the subagent's context, and only the relevant summary comes back to your main conversation. A prompt like this does it:

```text
Use a subagent to run the test suite and report only the failing tests with their error messages
```

The same approach works for other operations that consume significant context, such as fetching documentation or processing log files.